If the authentication option Claude detects for a new custom connector doesn't fit your remote Model Context Protocol (MCP) server, you can replace it. A server might call for "API key," for "No sign-in," or for "OAuth." In the OAuth case Claude also needs a way to identify itself, and the three on offer are "Your own OAuth client," "Automatic registration (DCR)," and "Claude's OAuth client (CIMD)." The detected option appears, and can be changed, under Sign-in method.